# Design note: placing two agents with different trust levels

**Platform:** Claude Managed Agents (beta, header `managed-agents-2026-04-01`) on Claude Models on Google Cloud (Anthropic managed), where support is also beta.

## Context

Two workloads are planned. A research agent reads public webpages, which are untrusted input. An orders agent changes order records, using a service key stored in a vault, the Managed Agents resource that holds credentials. The team wants the service that drives the research agent to have no access to the orders vault.

## First proposal

The initial sketch used one Google Cloud project with two workspaces, `research` and `orders`. Each calling service would receive its own IAM role, on the assumption that the role could be confined to its matching workspace.

## Why it was rejected

Google Cloud IAM is what decides who has access on this platform, and the reach of an IAM role is the whole project. A role granted in the project is valid for all of the workspaces in it. The research service's role would therefore cover `orders` as well as `research`, and the workspace boundary would not restrict it.

## Decision

The boundary moves up one level, from workspace to project.

| Google Cloud project | Workload | Vaults |
| --- | --- | --- |
| Project A | Research agent | Only the credentials for research |
| Project B | Orders agent | The orders service key |

Each service gets a role only in its own project.

## Rule for later additions

When a new workload or vault has a different trust level from those already in a project, it goes in a separate Google Cloud project. Adding a workspace inside an existing project does not narrow what an IAM role reaches.